During code review, Fatima spots a key written into a script address in a public web page and flags it as a leak. The author says it is meant to be there. She wants to know who is right.

That depends on which credential it is. For the Zoom Cobrowse SDK, the zoom-cobrowse-sdk skill (partner-built Zoom plugin, anthropics/knowledge-work-plugins) classes the SDK Key as public and safe on the client side. It is embedded in the CDN URL that loads the SDK and is used as the `app_key` claim in the JWT, the token that authenticates each role:

```javascript
`https://us01-zcb.zoom.us/static/resource/sdk/${ZOOM_SDK_KEY}/js/2.13.2`
```

The SDK Secret is different. It signs the JWTs, is private, and must never be exposed client-side. Fatima can approve the SDK Key in the page and should reject any change that puts the SDK Secret there.